# How to Skip, Pause and Resume the regulatory-legal Cold-Start Interview

The regulatory-legal plugin from Anthropic's claude-for-legal repository is configured through an interview, and that interview does not have to be finished in one sitting.

**1. Start the interview.**

```
/regulatory-legal:cold-start-interview
```

**2. Answer typed questions at your own speed.** When a question needs more than a quick tap, the skill directs Claude to say so ("This one needs a typed answer — I'll wait.") and to hold the next question until you respond.

**3. Skip what you don't have at hand.** For a policy folder, an existing watchlist or feed URLs, you can paste the contents, share a file path or say "skip for now." A skipped item is flagged as a gap in your configuration so that you can fill it later.

**4. Stop when you need to.** Say "pause", "stop" or "let me come back to this". Your progress is saved as a partial configuration at `~/.claude/plugins/config/claude-for-legal/regulatory-legal/CLAUDE.md`. Unanswered fields get `[PENDING]` markers, and this comment goes at the top of the file:

```
<!-- SETUP PAUSED AT: [section name] — run /regulatory-legal:cold-start-interview to resume -->
```

**5. Come back.** Run the same command again. The skill has Claude name the section where you paused and offer a choice between picking up there and starting over. Questions you already answered are not to be asked again.

**6. Review the open items.** Before the practice profile (your completed configuration) is written, Claude is to list each question that was skipped or answered with a placeholder, ask whether you want to fill any now, and wait for your reply. The skill forbids writing the profile with silent gaps.